A bookkeeping agent built on the Claude API reconciles invoices by calling tools, the functions that let it look up a ledger entry or update a record. The accountant watching the screen sees the work finish but gets no account of what was done. The developer has started stitching raw logs into a makeshift report.

A prompt line is simpler. Claude's latest models (the guidance covers current ones, including Claude 4.6 and later) are less verbose than previous models, so they might skip verbal summaries after tool calls and jump directly to the next action. When more visibility is wanted, ask for it:

```text
After completing a task that involves tool use, provide a quick summary of the work you've done.
```

The instruction asks Claude to close each reconciliation with a brief description in words. Individual models can differ from this default, and each model's prompting guide notes how.